A database administrator named Ingrid keeps losing track of which folder and model each Claude Code window is using, and how full its context is. She works on Windows and wants to show all three with PowerShell.

Claude Code's status line suits this. It sends JSON session data to a script on stdin and displays what the script prints. In PowerShell, `$input | Out-String | ConvertFrom-Json` parses the data, and `Write-Host` prints the line:

```powershell
$input_json = $input | Out-String | ConvertFrom-Json
$cwd = $input_json.cwd
$model = $input_json.model.display_name
$used = $input_json.context_window.used_percentage
$dirname = Split-Path $cwd -Leaf

if ($used) {
    Write-Host "$dirname [$model] ctx: $used%"
} else {
    Write-Host "$dirname [$model]"
}
```

`Split-Path $cwd -Leaf` yields the folder name, and the `else` branch omits the percentage when there is none. Ingrid saves this as `statusline.ps1` and sets the `statusLine` `command` to `powershell -NoProfile -File C:/Users/username/.claude/statusline.ps1`.